# Worked example: one `meeting.started` event through the Zoom plugin's handler

This walk-through uses the sample payload and Express.js handler from the meeting-lifecycle example in the partner-built Zoom plugin (anthropics/knowledge-work-plugins). A webhook request arrives with this body:

```json
{
  "event": "meeting.started",
  "event_ts": 1707486720000,
  "payload": {
    "account_id": "abc123",
    "object": {
      "id": "93123456789",
      "uuid": "xyzAbC1234==",
      "host_id": "def456",
      "topic": "Q1 Planning Meeting",
      "type": 2,
      "start_time": "2025-03-15T14:00:00Z",
      "duration": 60,
      "timezone": "America/New_York"
    }
  }
}
```

Three fields sit at the top: `event`, `event_ts` and `payload`. Inside `payload` are `account_id` and an `object` that describes the meeting. The handler that receives it is:

```javascript
app.post('/webhook', express.json(), (req, res) => {
  const { event, payload } = req.body;

  switch (event) {
    case 'meeting.started':
      console.log(`Meeting started: ${payload.object.topic}`);
      // Trigger recording, send notifications, etc.
      break;

    case 'meeting.ended':
      console.log(`Meeting ended: ${payload.object.topic}`);
      // Process analytics, download recordings, etc.
      break;

    case 'recording.completed':
      console.log(`Recording ready: ${payload.object.topic}`);
      // Download recording (see recording-pipeline.md)
      break;

    default:
      console.log(`Unhandled event: ${event}`);
  }

  // Respond with 200 to acknowledge receipt
  res.status(200).send();
});
```

First, the handler pulls `event` and `payload` out of `req.body`. The value `meeting.started` matches the first case, which reads `payload.object.topic` and logs `Meeting started: Q1 Planning Meeting`. At that point the example suggests triggering a recording or sending notifications. Control then leaves the switch and the route replies with status 200.

Had the event been `meeting.ended`, the suggested work would be processing analytics or downloading recordings. For `recording.completed`, the suggestion is to download the recording, a job covered in `recording-pipeline.md`. An event name with no case would be logged as unhandled and still acknowledged.